Turning the ID on a Compliance API activity into a name takes a lookup with a particular credential. Anthropic's Claude changelog gave the method when it announced general availability of transcripts for Claude for Microsoft 365 sessions in Excel, PowerPoint, Word, and Outlook. The credential to use is a Compliance Access Key, and the scope on that key should be `read:compliance_user_data`.